A user who asks Claude for a meeting transcript through Claude Desktop's local Microsoft 365 connector gets a permission error if only the default permissions are in place. The standard set includes `OnlineMeetings.Read` for the user's online meetings, but transcripts depend on a separate, optional read scope. A tenant administrator has to consent to it, and it must then be listed in the connector's `scope` field. That scope is `OnlineMeetingTranscript.Read.All`.